For an internal inventory page, a technical writer at a game studio needs to list what can be learned about each of the studio's agent memory containers: what it's called, what it holds, when it changed and whether it has been retired.

The `anthropic_beta_memory_store` data source in the Anthropic Terraform provider (public beta) retrieves a memory store and exposes seven read-only attributes. They are `id` (the store's `memstore_...` ID), `name`, `description`, `metadata`, `created_at`, `updated_at` and `archived_at`.

The three timestamps are strings in RFC 3339 format. `created_at` records when the store was created, `updated_at` when it was last changed, and `archived_at` when it was archived. If the store hasn't been archived, `archived_at` is `null`, so the writer can use that value to mark a store as still active on the inventory page.